The agents in Anthropic's `anthropics/financial-services` GitHub repository each ship in two forms. One is a Claude Cowork plugin that analysts install. The other is a Claude Managed Agent template that a firm's platform team deploys behind its own workflow engine. The templates live in the `managed-agent-cookbooks` directory, where every subdirectory is a deploy manifest. A manifest references the canonical system prompt and skills of the matching plugin, so both forms of an agent draw on one source of truth. The repository sums this up as "Same agent, same skills — pick your surface."